**How JSON outputs stream**

JSON outputs, the Claude API feature set through `output_config.format`, make Claude's response follow a JSON schema. When such a request is streamed, the JSON is delivered one key and value at a time. Long strings are handled a little differently: once a long string value passes its first 200 bytes, the remainder usually comes word by word. Some values are exceptions and can arrive whole, such as a string that has an `enum` or a `pattern`.